**We moved our chat backend to streaming and lost track of the dropped-thinking report. Which event has it, and can it change before the stream ends?**

Look in the `message_start` event. The `input_transformations` array, which records thinking blocks that the Claude API dropped or let through despite a mismatch, is inside that event's `message` object. You get it by sending the `thinking-binding-controls-2026-08-01` beta header to a model that supports thinking.

One case overrides the early value. After a mid-stream fallback, the `input_transformations` that counts arrives in the final `message_delta` event. Your handler should save the array from `message_start`, then use the one from the final `message_delta` when such a fallback has happened.